Anthropic's oncall-kit has no standing routine for new services, because detection is always deterministic. Before or at launch, the team asks Claude in the channel for starter rules:

```
@Claude {{service}} launches soon and has no alerts. Propose conservative
starter rules — borrow thresholds from our closest existing service's
mined values plus standard defaults — paste-ready for {{alerting tool}},
for a human to install before launch.
```

A human installs them. From the first real incident onward, the post-incident loop tunes them through triage's question "would a rule have caught this earlier?" and the alert-coverage report.